**Should I trust the server's suggested filename for plugin zips?**

*I usually save downloads under whatever `Content-Disposition` says. Any reason not to in my Python plugin exporter?*

There is one: the Claude Enterprise Plugins API derives that file name from the plugin's name, so it is not unique. Build the name from the plugin ID and version ID instead:

```python
client = anthropic.Anthropic()

plugin_id = "plugin_01Hq3vX8kZcN2mB7pR4tY9wL"
version_id = "pluginver_01Km7tL4pR9xF5sU2zV3jP6q"

with client.organization.plugins.versions.with_streaming_response.download(
    version_id,
    plugin_id=plugin_id,
) as response:
    response.stream_to_file(f"{plugin_id}_{version_id}.zip")
```

The version ID is positional and must be a real ID rather than `latest`. The key needs the `read:plugins` scope.